Priya, a marketing coordinator, had once copied her logins from her everyday browser into the browser inside Claude Desktop so that she wouldn't need to sign in to each site again. One morning after an update, the claude.ai tab in there showed her as signed out.

This was expected. The feature she had used is the built-in browser's cookie import, which brings cookies over from another browser. Claude Desktop v4.16336.0 (2026-11-03) removed claude.ai from the sites that this import covers. Anyone who had imported claude.ai earlier was signed out of it in the built-in browser at the next launch.

Running the import again won't bring that claude.ai sign-in back, because from v4.16336.0 the site is no longer among those whose cookies can be imported.